# Briefing: Runway on the Claude Marketplace

**What is offered.** Runway is available through the Claude Marketplace, labeled there as a "Creative AI platform" and "Powered by Claude." The product is Runway Creative, which uses AI to generate and edit video, images and audio. According to the listing, more than 65 million creators use it.

**What a team supplies.** Runway Creative works from the customer's own material. Footage, product shots and brand assets are the three inputs that the listing names.

**Who selects the models.** The platform includes Runway Agent, an agent powered by Claude. The listing claims that this agent picks the best model for each image, video or audio job, which spares the user from making that choice. It chooses among Runway's models and those of other leading labs, so a project is not confined to models that Runway built.

**How a successful ad is reused.** The listing also credits Runway Agent with scaling what works. Given a winning ad, the agent is said to produce new hooks, new formats and new languages from it for every channel. This capability starts from an ad that has already performed well.

**How purchasing works.** The action offered on the Marketplace page is "Request to buy." One condition affects how the purchase can be funded: an organization that already has an Anthropic commitment can apply it to Runway. The listing directs organizations to contact its team to find the path that fits them.